Someone who wants Claude to help with Google Ads or Google Analytics analysis, and who prefers a tool that costs nothing and has open source code, can find one among the Claude marketplace plugins. It appears in both the Marketing category and the APIs category. FlaiData made it, and the plugin is called Flai Google.